**Q: I assumed that even with Claude I'd have to write my own QC script for scRNA-seq from the ground up. Does the single-cell-rna-qc skill save me any of that?**

It does. The single-cell-rna-qc skill exists so that you don't have to write quality control (QC) code from scratch. With the skill installed, Claude helps you with three jobs on single-cell RNA-seq data: quickly assessing data quality, identifying low-quality cells and filtering them out, and generating the standard QC visualizations. It works on .h5ad and .h5 files and follows scverse best practices with MAD-based filtering.